**`get_current_datetime` in the Claude Academy tool use example**

`get_current_datetime` is the example tool function in the Claude Academy course on Claude with Google Cloud's Vertex AI. Its JSON schema, `get_current_datetime_schema`, is passed in the `tools` parameter of a Python request, alongside the user question "What is the exact time, formatted as HH:MM:SS?". In the example response, the assistant message includes a ToolUse block, the block that tells the developer's code which tool to call. That block names `get_current_datetime` and sets the input `date_format` to `"%H:%M:%S"`.